Shadow mode in Inference hooks for Claude Enterprise runs the hook against live traffic so that an organization can see its verdicts. The organization's AI security server, which answers allow or deny, receives whatever was chosen for checking and returns verdicts exactly as it would when enforcing. A deny blocks nothing, though: a request proceeds to the model even if the server denies it or can't be reached. Its purpose is tuning a policy on the organization's real traffic before enforcement starts.